A Zoom app's management type, either Admin-managed or User-managed, does more than label who manages the app: it affects which features and scopes are available. The Environment Setup guide in the Zoom plugin's team-chat skill, found in Anthropic's knowledge-work-plugins repository, marks this as important. It advises that anyone who changes the type later should reconfirm the features and scopes already selected for the app.